**`event_deltas` and token streaming**

`event_deltas` is the query param that provides token streaming in the Chat SDK × Claude Managed Agents quickstart (anthropics/claude-quickstarts). The bridge in `src/managed-agents.ts` always opens the Managed Agents event stream with it:

```
event_deltas: ["agent.message"]
```

Every agent message then arrives as three things: `event_start`, giving the id the buffered message will carry; a run of `event_delta` text fragments while the model writes; and the buffered `agent.message`. On `event_start` the bridge opens a streamed `thread.post(asyncIterable)`, pushes each fragment straight through, and closes it when the buffered event comes.